**Does closing the tab stop a Claude Code cloud session?**

*I closed my browser tab at claude.ai/code to cancel a task, figuring that ends it. Later I noticed the session had kept going. Is that a bug?*

That's expected behavior. Closing the tab or navigating away doesn't stop a Claude Code cloud session, which runs on cloud infrastructure. It continues in the background until Claude finishes the current task, and then it idles.

To tidy up your sessions, use the sidebar, which gives you two options. Archiving a session hides it from your list, and you can also delete a session from there.